An operations analyst at a nonprofit is designing a table of her organization's Claude bot accounts. She wants columns for who set each one up, when it last changed, and whether it has been retired, and she needs to know what data is available.

List Service Accounts (`GET /v1/organizations/service_accounts`), in the Claude API's beta organization API, supplies it. In the endpoint's example response, a service account object has eleven fields:

- Identity and role: `id`, `name`, `description`, `type`, `organization_role`
- Creation: `created_at`, `created_by_actor_id`
- Updates: `updated_at`, `updated_by_actor_id`
- Archiving: `archived_at`, `archived_by_actor_id`

To see retired accounts in her table, she adds `include_archived=true`, since archived service accounts are omitted by default. The request needs an OAuth access token with the `org:admin` scope; an Admin API key is not accepted.